`status` is a read-only attribute of `anthropic_beta_deployment` in the Anthropic Terraform provider, and its value is either `active` or `paused`. Archived deployments report `active` with `archived_at` set. `paused_reason` explains why a deployment is paused: it is non-null exactly when `status` is `paused` and null otherwise. The remaining read-only attributes are `id`, `created_at` and `updated_at`.